**Why adding an MCP pattern leaves message delivery untouched**

Requests, responses, and notifications are the only JSON-RPC ingredients of a message pattern in the Model Context Protocol (MCP) specification, revision 2026-07-28. A pattern added by a protocol revision is a new arrangement of those same three message kinds. As a result, no modification is needed in the layer that frames and delivers messages between client and server, the transport.